Marketing teams that want their AI marketing decisions backed by data, without leaving Claude, are the audience for one of the plugins in the Claude marketplace. That plugin is Bluefish, which carries the tagline "Agentic Marketing for the Fortune 500" and makes Bluefish data available directly in Claude. Its listing can be found at claude.com/marketplace/plugins/bluefish.